**`mcp__Claude_Code_Remote__add_repo` and other single-tool rules**

`mcp__Claude_Code_Remote__add_repo` is a deny rule that turns off one tool, `add_repo`, of Claude Code Remote, the MCP server Anthropic attaches to Claude Code cloud sessions. The other tools stay available. It is formed from the server rule plus two more underscores and the tool name. The server registers under one of three names, so repeat the suffix on each:

```json
{
  "permissions": {
    "deny": [
      "mcp__Claude_Code_Remote__add_repo",
      "mcp__claude-code-remote__add_repo",
      "mcp__bf7c680d-5fdc-5ef4-b4a0-abadb619bf0a__add_repo"
    ]
  }
}
```

Self-hosted environments, where operators set such rules, are a public beta on Team and Enterprise plans.